The Python MCP Server Implementation Guide, a reference file of the mcp-builder skill in Anthropic's anthropics/skills repository, points elsewhere for complete documentation of the MCP Python SDK. It tells Claude to load that documentation with WebFetch from this address, which is the README on the main branch of the `modelcontextprotocol/python-sdk` repository:

`https://raw.githubusercontent.com/modelcontextprotocol/python-sdk/main/README.md`